`rendering/claude-artifact.md` is an instruction file in the `k12-lesson-plan-creation` skill, part of Anthropic's GitHub repository anthropics/k12-teacher-skills. It applies when step 5b of the skill has found a Design type, the type from which a Design canvas is created. The file has Claude make one canvas per lesson. That canvas holds the lesson's Design pages as US-Letter pages, which the teacher edits in place in Claude and then exports as a PDF to print.